**Questions and answers: planning context management for a Claude API agent**

*My agent's context keeps growing. Where do I begin?*
Begin with a diagnosis, because the Claude API's three primitives solve different problems. Long, accumulating dialogue points to compaction, which summarizes the conversation. Large tool outputs that can be fetched again point to tool-result clearing. Knowledge that has to survive from one session to the next points to the memory tool.

*How can I tell how large my documents are?*
The Anthropic Python SDK counts tokens through the API:

```python
import anthropic

client = anthropic.Anthropic()
MODEL = "claude-sonnet-4-6"
text = "Killifish is the shortest-lived vertebrate."

n_tokens = client.messages.count_tokens(
    model=MODEL, messages=[{"role": "user", "content": text}]
).input_tokens
```

The Claude Cookbook context engineering notebook (March 20, 2026) makes this call with `claude-sonnet-4-6` and keeps the results in an in-memory dict keyed by text, which speeds up repeat runs.

*If file reads dominate and I use clearing, does the agent forget what it did?*
The record of the call remains. Clearing is a sub-transcript operation: only old `tool_result` blocks are replaced, each with a short placeholder. The `tool_use` record, the user's messages and the assistant's reasoning are left intact.

*If I need memory, where do the notes live?*
They live in storage that you build. With the memory tool (`memory_20250818`), the developer implements the backend and so controls both the content stored and its retention period. Your client implements `view`, `create`, `str_replace`, `insert`, `delete` and `rename`.